"I'd like to get a quote for my car insurance" is the customer request that opens the final sample dialogue in Anthropic's Acme Insurance prompt, a Python example for the Claude API. The sample reply does not give a price. It asks for the vehicle's make and model, the year of manufacture, the approximate mileage and the primary driver's age, and it adds that the quoting tool will be used once those arrive. Those details line up with `make`, `model`, `year`, `mileage` and `driver_age`, the required inputs of the tool named `get_quote`.